Mateo, a developer at a coaching business, is asked to change how one of the company's Zoom boards is shared. He expects to sift through a long set of configuration calls to find the right one.

There is just one to find. The Whiteboard reference in the Zoom plugin, a partner-built Claude plugin in Anthropic's knowledge-work-plugins repository, shows a single operation under the Settings tag of the Zoom Whiteboard API:

```
PATCH /whiteboards/{whiteboardId}/share_setting
```

Its operation ID is `UpdateAWhiteboardShareSetting`, and it updates a whiteboard's share setting. Mateo puts the board's ID in place of `{whiteboardId}` and adds the path to the base URL `https://api.zoom.us/v2`. Since the reference says scope names are defined per operation, he should check the exact scopes on the Zoom API Hub page for this operation before implementing the call.